The Claude Agent SDK keeps three kinds of agent state on the container's filesystem by default. They are session transcripts, `CLAUDE.md` memory files, and the artifacts in a session's working directory. All three are lost if the container restarts, if the deployment scales down, or if the workload moves to a different node.